**Setting Claude Tag instructions and reply mode from Ruby**

To set the instructions of a Claude Tag Bundle from Ruby, the operation is Update Bundle, which the Anthropic Ruby SDK introduced on 2026-11-16 in 2.9.0. The reply mode in Claude Tag Slack channel settings is `reply_mode`, introduced on 2026-11-10 in 2.8.0, the release that also brought Claude Tag metrics to analytics summaries and users reports. The Claude Tag endpoints, which are for Claude Enterprise organizations, first appeared on 2026-10-23 in 2.3.0.